**What $60 buys in the Message Batches API**

A fixed budget turns the usual pricing question around: given the money, how many tokens can a job process? The Message Batches API handles Claude Messages requests asynchronously and bills all usage at 50 percent of standard API prices. Rates are quoted per MTok, short for one million tokens. The table spends $60 entirely on input or entirely on output.

| Model | Batch input / output per MTok | All input | All output |
| --- | --- | --- | --- |
| Claude Haiku 5.5, prompts up to 100,000 tokens | $0.05 / $0.25 | 1,200 MTok | 240 MTok |
| Claude Haiku 5.5, prompts over 100,000 tokens | $0.25 / $1.25 | 240 MTok | 48 MTok |
| Claude Haiku 4.5 | $0.50 / $2.50 | 120 MTok | 24 MTok |
| Claude Sonnet 5.6, 5.5, 5 | $1 / $5 | 60 MTok | 12 MTok |
| Claude Sonnet 4.6 | $1.50 / $7.50 | 40 MTok | 8 MTok |
| Claude Opus 5.6 | $2 / $10 | 30 MTok | 6 MTok |
| Claude Fable 5.2 | $4 / $20 | 15 MTok | 3 MTok |
| Claude Fable 5.1, Fable 5 | $5 / $25 | 12 MTok | 2.4 MTok |

The output column is always a fifth of the input column, because each model's batch output rate is five times its input rate.

The first row is the cheapest batch rate on offer, and it holds only while a prompt stays within 100,000 tokens. Longer Haiku 5.5 prompts still stretch the budget twice as far as Haiku 4.5 does. Fable 5.2 yields half the volume of Opus 5.6, being double its price. A real job consumes both token types, so its totals fall below these ceilings.